**`agent.tools` and `tool.configs` in the Python SDK**

`agent.tools` lists the tools of the Claude Managed Agents agent (beta header `managed-agents-2026-04-01`) that `client.beta.agents.create` returns in Python. The item whose `type` equals `"agent_toolset_20260401"` is the agent toolset, and its `configs` attribute holds the per-tool entries, such as those for `web_search` and `web_fetch`. Calling `to_dict()` on each entry yields a value that `json.dumps` can serialize. Here `agent` is the returned object:

```python
import json

for tool in agent.tools:
    if tool.type == "agent_toolset_20260401":
        print(json.dumps([config.to_dict() for config in tool.configs], indent=2))
```